**Q: My manager asked me to move our Java backend over to claude-sonnet-5. I've never upgraded this library before. What version number should I look for?**

Look for version 2.46.0 or later of the Anthropic Java SDK. That release, dated 2026-06-30, added support for claude-sonnet-5, and it was the only feature listed for the version. Version 2.47.0 carries the same date but concerns Managed Agents features such as event delta streaming and agent overrides. Check the model name closely too. The similar-looking claude-sonnet-4-6 was added earlier, in version 2.15.0 (2026-02-19), and claude-sonnet-5-6 was added later, in version 3.26.0 (2026-12-21).